**Delisting and people who already installed the plugin**

Delisting is the step that asks Anthropic's directory to stop listing a live plugin, started with **Delist plugin** in the page header menu of the developer portal at claude.ai/directory/manage. Its effects reach existing users as well as the listing. People who already installed the plugin stop getting updates, and their copy of the plugin may be removed. A developer who wants to change what is listed can update the published plugin instead.